SAP Fiori MCP Server, a Claude Code plugin in the Claude plugin marketplace, has a stated use that its listing sums up in one line: "Build and modify SAP Fiori applications with AI assistance." The claim covers two activities, creating SAP Fiori applications and changing them, and in both cases the work is done with help from AI.